**True or false: six statements about OAuth and MCP tunnels in Claude Enterprise**

An MCP tunnel lets Claude reach MCP servers through tunnel hostnames such as `auth.abc123.tunnel.anthropic.com`. Judge each statement before reading the answer.

**1. "Put all the OAuth endpoints on the tunnel hostname."** False. The member's browser loads the authorization endpoint, and tunnel hostnames take connections from Claude alone. That endpoint must be public or on a corporate network the device is on.

**2. "The token endpoint may be on a tunnel hostname."** True. Claude calls it, along with the metadata and any dynamic client registration endpoint, and each may be public or tunneled.

**3. "Tunnel OAuth configuration works only with your own OAuth client."** False. This connector setting, which stores the OAuth URLs so the metadata documents need no edits, also supports dynamic client registration. The form merely selects **Your own OAuth client** when the Owner turns the setting on.

**4. "Existing connections survive a move to Tunnel OAuth configuration."** False. The method needs a new connector, so connected members have to connect again.

**5. "Split metadata affects nothing but Claude."** False. With this method the documents carry one hostname for browsers and a tunnel hostname for Claude, and the `issuer` changes for each application that validates it. Members might also need to reconnect. Use it when no case for Tunnel OAuth configuration applies.

**6. "The engineer who edits the tunnel can finish the job alone."** Not necessarily. An editable, running Helm or Docker Compose tunnel with a route to the MCP server is one prerequisite, and the authorization server's metadata (usually at `/.well-known/openid-configuration` or `/.well-known/oauth-authorization-server`) is another. Adding the connector takes an Owner or Primary Owner.